**Finding the branch a commit landed on (TypeScript Agent SDK)**

After Claude commits through the `Bash` tool, an app may want the name of the branch involved. Claude Code takes that name from the summary line git prints for the commit. A detached HEAD commit gets no value, so code has to allow for `undefined`. With Agent SDK v0.3.227 or later, the name is available in `BashOutput` at `gitOperation.commit.branch`, beside the commit's `sha` and `kind`.

```typescript
import type { BashOutput } from "@anthropic-ai/claude-agent-sdk/sdk-tools";

function commitBranch(out: BashOutput): string | undefined {
  return out.gitOperation?.commit?.branch;
}
```